A training coordinator at a logistics company wants to know which of the skills her organization has in Claude were actually used last Tuesday, the day after a workshop she ran. A single total would not help her, because she needs the picture broken down skill by skill for that one date.

The Claude API covers this in its organization analytics section, with an endpoint called Get Skill Usage. It returns per-skill usage for a given day, which matches her question in both breakdown and time span. The request is a GET call:

```
GET /v1/organizations/analytics/skills
```

Results come with cursor-based pagination, meaning they arrive in pages, and a cursor marks the position from which the next page continues. A script gathering Tuesday's usage would follow the cursor from page to page until it has collected the whole day's list.